The `auto_paging_each` method takes a block and runs it for the items of a Claude API list result, fetching more pages as they are needed. Every list response in the Anthropic Ruby SDK includes this auto-paginating iterator. List methods in the Claude API are paginated, and the iterator removes the work of asking for each following page yourself.

```ruby
anthropic = Anthropic::Client.new
page = anthropic.messages.batches.list(limit: 20)

page.auto_paging_each do |batch|
  puts(batch.id)
end
```